Slow, timeout, latency, down and degraded are words that mark a speed, reliability or availability problem, categorized as Performance. Reports of missing data, incorrect data or duplicates concern data quality, migration or import/export, and belong to Data. Terms like data breach, unauthorized, vulnerability, GDPR or SOC 2 indicate a security concern, a data access issue or a compliance question, which goes under Security. The ticket-triage skill in Anthropic's customer-support plugin lists these signal words in its category taxonomy.